After an acquisition, Adaeze, an IT director, learns that her company's parent organization for Claude has a second company login set up. Three administrators could have added it, and nobody remembers when it happened.

She finds the record in Claude's Compliance API activity feed. The activity `org_idp_connection_created` records that an identity provider (IdP) connection was added to the parent organization:

```
GET /v1/compliance/activities?activity_types[]=org_idp_connection_created
```

Each matching activity carries `idp_connection_id`, which identifies the new connection and looks like "idpc_01Ab...", and `display_name`, the name the administrator gave it. The record also has an `actor` and an optional `created_at`. Adaeze matches the display name to the login she was told about and notes its ID. A page can hold fewer activities than `limit` while `has_more` is `true`, so she keeps paging until `has_more` is `false`.